`list_roots` and `read_dir` are the two tools Claude uses to find a file in the Claude Academy example of Model Context Protocol (MCP) roots, which are the local directories granted to an MCP server. The workflow has four steps:

1. The user asks to convert a video file.
2. Claude calls `list_roots` to see which directories it can access.
3. Claude calls `read_dir` on the accessible directories to find the file.
4. Claude calls the conversion tool with the full path.

The lookup is automatic, so the user never types a path.